A monorepo at an online retailer receives a flood of pull requests each day, many of them tiny or unfinished. Its lead, Farah, wants Claude to look only at the ones that authors choose, and only when those are ready.

The **Manual (@claude review)** option of the **Review runs** setting in Claude Code Review fits both goals. It is useful for high-traffic repositories where specific pull requests are opted into review, and for starting reviews only once pull requests are ready. An Owner or Claude Ship admin selects it for the repository, and reviews then run on request. A developer with write access requests one by commenting on the pull request:

```
@claude review
```

To also subscribe that pull request to reviews on subsequent pushes, provided it isn't a draft or from a fork, the comment is:

```
@claude review always
```